# How to handle laptops, staging, and preview builds with one Claude Platform OAuth app

Claude Platform OAuth is a Beta Service and might not be suitable for production use. An app gets at most 10 registered redirect URIs, so spend them deliberately.

**Step 1: cover all developer ports with one entry.** Register `http://localhost:*/callback`. The asterisk in the port position matches any port, and it is the only exception to exact matching. Local-development URIs on `localhost`, `127.0.0.1`, or `[::1]` may use HTTP.

**Step 2: register each hosted environment in full.** Use HTTPS and the complete path:

```text
https://staging.example.com/oauth/callback
https://app.example.com/oauth/callback
```

No URI may contain a fragment, which rules out hash routes such as `https://app.example.com/#/callback`.

**Step 3: don't plan on a pattern for preview builds.** A hostname such as `pr-123.example.com` has to be registered exactly, since wildcards and prefixes aren't matched. With 10 slots, it's simpler to test the approval flow on staging.

**Step 4: remember which URI each attempt used.** Save it next to the PKCE `code_verifier`. The code exchange must repeat the same `redirect_uri` that the authorization request sent, together with `grant_type=authorization_code`, `code`, `code_verifier`, `client_id`, `client_assertion_type`, and `client_assertion`. On a laptop, that means the actual value sent, such as `http://localhost:5173/callback`.

**Step 5: mind the timers while debugging.** The `request_uri` from the pushed authorization request (PAR) endpoint lasts 10 minutes, and the authorization code lasts 5. Each works once, so a long pause at a breakpoint or a second run needs a fresh attempt.

**Step 6: know where errors go.** `auth.claude.com` sends an error to your callback only when `redirect_uri` matches a registered URI. For an unregistered value it doesn't redirect the browser, and your handler receives nothing.